Trimming thinking blocks from the end of a Claude API conversation calls for one test first: has the latest assistant turn called a tool whose answer is still outstanding? If so, that turn's thinking should stay in the history. The same holds for any approach to leaving thinking out under preserved thinking. The case is identified by a `tool_use` block that is still waiting for its matching `tool_result`.